Cross-app mode, in which Claude reads from one Microsoft 365 app and edits in another, has plan and installation prerequisites. The user needs a paid Claude plan: Pro, Max, Team, or Enterprise. Four add-ins are installed from Microsoft AppSource: Claude for Excel, Claude for PowerPoint, Claude for Word, and Claude for Outlook. Installation is not the last step, since each app has to be opened and its add-in activated at least once before cross-app features are used.